**Q: I'd like ultracode in Claude Code, but I want to stay at `medium` effort. Are the two tied together?**

In Claude Code v2.1.284 or later, they're separate. Ultracode is the setting under which Claude orchestrates dynamic workflows for substantive tasks, and the effort level controls how much Claude reasons. Turning ultracode on or off with `/effort` or the `ultracode` setting leaves the level unchanged, and picking a level in the `/effort` slider or `/model` picker leaves ultracode as it was. If `CLAUDE_CODE_EFFORT_LEVEL` or an effort cap sets the session's level, ultracode stays on at that level.

Avoid the `--effort ultracode` flag and the Agent SDK value `effortLevel: "ultracode"` for this purpose, because they also set `xhigh`. The model must still support `xhigh` effort, and workflows must be turned on.